The desktop extension allowlist, once an Owner or Primary Owner of a Team or Enterprise plan enables it, affects extensions that users already have. The Claude desktop app turns off any installed desktop extension that isn't on the allowlist. Those extensions are not removed: they stay installed. Users see a message that lists the ones that were turned off.